**Our org already has zero data retention set up for Claude Code. I heard that locks us out of smart reports entirely. True?**

No, it narrows the coverage without removing the feature. When a Claude Enterprise organization uses zero data retention for Claude Code, its smart reports still analyze chat and Claude Cowork, while Claude Code is left out. Your reports therefore won't reflect the team's Claude Code sessions. The setups that do block smart reports completely are different ones: customer-managed encryption keys (CMEK), a HIPAA configuration, and a hybrid deployment that runs inference on your own cloud provider.